Priya builds claim-processing software for an insurer. A colleague pasted a string starting with `sesn_` into a bug ticket and asked her to find out what happened to that agent run on AWS. She has the identifier and nothing else.

The call she needs is Get Session (Amazon Bedrock), part of the beta Claude API. It retrieves a single Managed Agents session on Amazon Bedrock:

```
GET /anthropic/v1/sessions/{session_id}
```

The one path parameter, `session_id`, is a string holding the unique identifier of the session to retrieve. Priya puts the value from the ticket in that position. For an ID of `sesn_011CZkZAtmR3yMPDzynEDxu7`, the path becomes `/anthropic/v1/sessions/sesn_011CZkZAtmR3yMPDzynEDxu7`. The method is GET, and the response describes that one session.